# Design Note: One Ruby Class Tree for Schema and Result

**Situation.** A small maths trivia service calls Claude Opus 5.6 through the Anthropic Ruby SDK and needs a list of notable numbers as objects. It uses structured outputs, the stable Claude API feature that makes responses follow a JSON schema.

**Decision.** Describe the data once, as two `Anthropic::BaseModel` subclasses, and let those classes serve on both sides of the call.

```ruby
class FamousNumber < Anthropic::BaseModel
  required :value, Float
  optional :reason, String, doc: "why is this number mathematically significant?"
end

class Output < Anthropic::BaseModel
  required :numbers, Anthropic::ArrayOf[FamousNumber]
end

message = client.messages.create(
  model: Anthropic::Model::CLAUDE_OPUS_5_6,
  max_tokens: 1024,
  messages: [{ role: "user", content: "give me some famous numbers" }],
  output_config: { format: Output }
)

message.parsed_output
# => #<Output numbers=[#<FamousNumber value=3.14159... reason="Pi is...">...]>
```

**Outbound.** The outer class is handed directly to `client.messages.create` as `output_config: { format: Output }`. `FamousNumber` comes along because `Output` names it as the element type of `numbers`, which is how one model nests inside another.

**Inbound.** `message.parsed_output` is an instance of `Output`, and each entry in `numbers` is a `FamousNumber` instance. Since `reason` is declared with `optional`, only `value` is required in an entry.

**Room to grow.** The design uses two of the four extra definition features that the Ruby SDK offers: `doc:` for field descriptions and `Anthropic::ArrayOf[T]` for typed arrays. The remaining two cover likely additions. A category field with set choices would use `Anthropic::EnumOf[:a, :b]`, and a field that accepts more than one type would use the union helper `Anthropic::UnionOf[T1, T2]`.